A web agency's chat panel lets staff trigger site deploys and keep typing. Its rendering code assumes a side question is always answered before the deploy finishes.

With async tools in Claude Managed Agents (beta, header `managed-agents-2026-04-01`), the agent can respond while a tool call is open, but the sequence isn't fixed. One possible stream follows, where the client sends both `user` events and `E1` is the ID of the call's event:

```text
agent.custom_tool_use      E1, deploy
session.status_idle        requires_action, event_ids: [E1]
session.status_running
user.message               "While that runs, draft the release note."
agent.message              the draft
session.status_idle        requires_action, event_ids: [E1]
session.status_running
user.custom_tool_result    E1
agent.message              the outcome of the deploy
session.status_idle        end_turn
```

Here the draft precedes the result. Other orders are also correct, so the panel shouldn't depend on the reply arriving before `user.custom_tool_result`.